`platform.claude.com/spending/spend-limits` is the address of the Spend limits page in the Claude Console. For an organization on Claude Models on Google Cloud (Anthropic managed), it displays the monthly spend cap of the organization's usage tier and allows lower limits to be set. Setting a limit requires at least one recipient for spend limit emails. If nobody has been added yet, the Claude Console asks for one.